**Troubleshooting: features that stop after `allowManagedHooksOnly` is turned on in Claude Code**

An administrator who sets `allowManagedHooksOnly` to `true` in managed settings limits Claude Code to the organization's hooks. The key also affects several hook-like features, which explains the symptoms below.

*A force-enabled plugin is disabled in the terminal.* Check whether the plugin has a `command` source. In terminal sessions Claude Code disables such plugins under this key, even when managed settings force-enable them. Setting `disableCommandPluginSources` explicitly to `false` allows them; leaving it unset does not.

*A marketplace's `headersHelper` command no longer runs.* On Claude Code v2.1.238 or later, these commands are blocked unless `disableCommandPluginSources` is explicitly `false`. A marketplace that managed settings themselves declare is exempt from the block.

*A plugin's monitors never start.* On v2.1.310 or later, monitors start only for plugins that managed settings force-enable through `enabledPlugins`. Monitors of any other plugin stay off.

*My custom status line or file suggestion command is ignored.* Claude Code reads `statusLine` and `fileSuggestion` from managed settings only, and skips your value without a warning. If managed settings don't define the key, the status line is disabled, or `@` autocomplete falls back to the built-in file suggestion.

*`/goal` won't run.* The command depends on hooks, so it is unavailable while `allowManagedHooksOnly` is set. The same failure appears when hooks are switched off with `disableAllHooks`. While hooks are disabled, the `/hooks` menu displays a notice in place of your hooks.